**Q: We run on Claude Platform on AWS. Do I list dreams the same way, with api.anthropic.com and a bearer key?**

Both the host and the authentication differ. On Claude Platform on AWS, the beta List Dreams request goes to a regional `aws-external-anthropic` host and is signed with AWS credentials through curl's `--aws-sigv4` and `--user` options. The example also sends your session token in `x-amz-security-token` and your workspace in `anthropic-workspace-id`, along with the version and beta headers:

```bash
curl https://aws-external-anthropic.$AWS_REGION.api.aws/v1/dreams \
    -H 'anthropic-version: 2026-10-21' \
    -H 'anthropic-beta: dreaming-2026-04-21' \
    --aws-sigv4 "aws:amz:$AWS_REGION:aws-external-anthropic" \
    --user "$AWS_ACCESS_KEY_ID:$AWS_SECRET_ACCESS_KEY" \
    -H "x-amz-security-token: $AWS_SESSION_TOKEN" \
    -H "anthropic-workspace-id: $ANTHROPIC_AWS_WORKSPACE_ID"
```